The Usage and Cost Analytics API supplies usage and cost reports to both Claude Console (Claude Platform) organizations and Claude Enterprise (claude.ai) organizations. The Claude Enterprise Analytics API is a second route to usage and cost reports, and it is offered to Claude Enterprise organizations. An Enterprise organization therefore has two APIs for these reports.